`system-prompt-design.md` is a reference file in the plugin-dev toolkit, a plugin for developing Claude Code plugins that lives in Anthropic's `claude-plugins-official` GitHub repository. The file belongs to the toolkit's agent-development skill and sits at `plugins/plugin-dev/skills/agent-development/references/system-prompt-design.md`. Its title is "System Prompt Design Patterns", and it describes itself as a "Complete guide to writing effective agent system prompts that enable autonomous, high-quality operation."